# Field glossary: the words behind a ZDR eligibility mark

These terms apply to a company that serves Claude to its own customers and offers some of them zero data retention (ZDR).

**End customer.** A company that has a direct agreement with you.

**Mark.** An entry on a user profile declaring one end customer ZDR-eligible. It covers only the customer you checked, so that profile is never reused for anyone else, and its ID goes on each request for that customer.

**`policy_attestations`.** The profile field that holds the mark, written through `POST /v1/user_profiles/{id}`. The mark uses the key `efs_edc_20261119`, and the field's other keys are left unchanged.

**List value.** The mark for a customer matched against Anthropic's eligibility list: `{"type": "list", "eligibility_list_id": "elst_..."}`. The ID is that of the version you matched against. An unpublished or retired version produces a `400`.

**Attestation beta.** `platform-efs-attestation-2026-11-05`, sent in the `anthropic-beta` header with no `user-profiles-` beta beside it. An update without it returns `400`, and reading the mark later takes the same header. The SDK and CLI add it for the eligibility list requests, but you pass it yourself on the update, which in the Python SDK means `betas=["platform-efs-attestation-2026-11-05"]` on `client.beta.user_profiles.update`.

**What the mark asserts.** It tells Anthropic that you established eligibility as your terms require. Where those terms require records, it also says that you hold them, and Anthropic might audit them.

**Ready to announce.** The state in which you may tell a customer that ZDR applies. A mark is one of four conditions: access is on, eligibility is recorded, the customer is marked, and their traffic runs through the workspace with ZDR. The mark is written after access is on and before the traffic moves.